# Pre-Launch Checklist: An Unattended Managed Agents Job That Uses MCP

Before scheduling a Claude Managed Agents job that no person will watch, walk through these checks. They assume the Python SDK's beta calls and an agent that uses an MCP server, meaning a tool server reached by URL.

**Server declaration holds no secrets.** The `mcp_servers` parameter of `client.beta.agents.create` should look like this, with credentials kept in a vault instead:

```python
mcp_servers=[
    {"type": "url", "name": "my-tools", "url": "https://my-mcp-server.example.com/sse"},
]
```

**Names agree.** The agent's `tools` list needs `{"type": "mcp_toolset", "mcp_server_name": "my-tools"}`. Compare the strings: `mcp_server_name` matches the server's `name`. Having `agent_toolset_20260401` in the same list is fine.

**Web tools are off unless the job needs the web.** Per-tool entries in `configs` disable them while `default_config` stays enabled:

```python
{
    "type": "agent_toolset_20260401",
    "default_config": {"enabled": True, "permission_policy": {"type": "auto"}},
    "configs": [
        {"name": "web_fetch", "enabled": False},
        {"name": "web_search", "enabled": False},
    ],
}
```

**Paused calls get a safe answer.** The `auto` permission policy means that a tool call can stop and wait for approval. Since this run is unwatched, the handler replies `deny`. Reject any handler that sends `allow` for every paused call.

**Cleanup uses the intended method.** Decide whether finished sessions are archived or deleted, because the SDK has a distinct call for each. `client.beta.sessions.archive(session_id=...)` archives a session, and `client.beta.sessions.delete(session_id=...)` deletes it.

**Agent creation sits in setup.** Agents are persistent, so the scheduled code reuses a stored agent ID and does not call `agents.create` on each run.